Prompts in an MCP (Model Context Protocol) server, meaning the pre-built instructions offered to clients, should meet three standards. They should be high quality, they should be well tested, and they should be relevant to the overall purpose of the server. As an example of relevance, formatting prompts make sense on a document-management server, because that server specializes in document operations.